**Q: Zoom Video SDK, Windows, C++. What controls my own camera, mic, screen share and chat?**

The helpers do. In the singleton tree laid out by the Zoom plugin's "SDK Architecture Pattern" guide (in anthropics/knowledge-work-plugins), Level 1 sits directly under the root `sdk` object and holds the helpers that control your own streams. There is one getter each for video, audio, share and chat:

```cpp
IZoomVideoSDK* sdk = CreateZoomVideoSDKObj();

IZoomVideoSDKVideoHelper* videoHelper = sdk->getVideoHelper();
IZoomVideoSDKAudioHelper* audioHelper = sdk->getAudioHelper();
IZoomVideoSDKShareHelper* shareHelper = sdk->getShareHelper();
IZoomVideoSDKChatHelper* chatHelper = sdk->getChatHelper();
```

You retrieve these helpers from the SDK rather than constructing them. The lower levels of the tree, reached separately, cover the session, its users and each user's video objects.